Scoring "cat" on two axes, cute and big, gives something like `[ 8.0, 3.5 ]`, and adding a third axis for "dangerous" could help separate a tiger from a kitten. Large language models such as Claude go much further and score each token on thousands of axes. No single count applies to every model, though 4,096 appears commonly among open-weight models. These axes are the dimensions of an embedding.